**Deciding whether Claude may magnify part of the screen**

Whether Claude can request a closer look at a screen region depends on which computer use version is in the request. With the earlier beta tool, it cannot unless `enable_zoom` was set, because that field starts at `false`. With the toolset, it can by default, including when `configs` is left out altogether. Ask one question while migrating: does your environment implement that action? If it does, accept the default. If it does not, either build it or add this to the `computer_toolset_20260801` entry to disable the `zoom` member:

```json
"configs": {"zoom": {"enabled": false}}
```